The agent and environment IDs that `src/resources.ts` reads in the Slack × Claude Managed Agents quickstart (anthropics/claude-quickstarts) are stored in `claude-lock.json`. They are written there when the two resources are created from `agents/slack-assistant.md` and `environments/slack-assistant.yaml`, and later edits to those files land on the same resources at the next run. The server is a separate matter, started with `bun run dev`. The provisioning command, issued from the quickstart directory with ant 2.0 or later, is `ant apply --yes agents environments`.